Two considerations lay behind a model addition at the legal AI company Harvey: a commitment to giving customers choice, and evaluation results showing statistically significant improvements on complex workflows where long-context reasoning is essential. The model family that produced those results and joined Harvey's platform was Claude. Anthropic's case study on Harvey reports the finding without identifying a specific Claude version.